**Which plugin options a VS Code user is asked for**

An option that a Claude Code plugin marks `required`, leaves without a `default`, and that the user hasn't set yet is requested right after installation in VS Code. Options that are optional or that have a default fall outside that request. These options come from `userConfig` in the plugin's `.claude-plugin/plugin.json`, and the form that asks for them follows an install from the plugins dialog of the Claude Code VS Code extension.